Is automatic refusal retry limited to Python? It isn't: a Java backend, a Go service or a TypeScript app can use it too, and so can code in PHP, Ruby or C#. The Claude SDK for each of these seven languages, Python included, contains middleware that resends a refused request to listed fallback models. The feature is in beta and goes by the name client-side fallback.